**Is there a Claude plugin for making Sigma dashboards, or is that only a third-party experiment that Anthropic hasn't looked at?**

There is one, and it carries Anthropic's mark. The Claude marketplace lists a plugin called Sigma, made by Sigma Computing, and the listing is labeled "Anthropic verified". So the plugin does come from a company other than Anthropic, but it isn't an unlisted experiment.

As for what it does, the listing describes it this way: "Build finished Sigma dashboards and data apps from a conversation, connected to your Sigma organization." By that description, the starting point is a conversation, the output is a completed dashboard or data app, and the plugin works in connection with the user's own Sigma organization.